**The feed says a Smart Report was deleted, yet it's still in our report list. How is that possible?**

Check `purge_confirmed` on the `claude_insights_report_deleted` activity from the Compliance API (`GET /v1/compliance/activities`). This optional boolean says whether the Smart Report was also removed from the organization's report list, in addition to having its document removed. A value of false means the document is gone but the list entry was not removed, which can happen if, for example, the report was unarchived at the same time. In that case the report may keep appearing in the list until a later delete succeeds. Events recorded before `purge_confirmed` existed don't have it set, so they don't tell you either way.